Pmitz is a plugin listed in the Claude Marketplace. Its job is to add three things to an application that uses Pmitz: subscription plans, feature access and usage limits. The plugin supports two settings for this work, either your own server or a sandbox, and it can be installed from its listing with the "Add to Claude" button.